**Narrowing a report to two file types that were shared**

For a newsletter, a knowledge manager wants the day's shared Markdown documents and shared SVG graphics made in Claude. He currently downloads every row and deletes the unwanted ones by hand.

The Claude API's Get Artifact Activity endpoint, `GET /v1/organizations/analytics/artifacts`, can do that scoping through `filter[]`. Each value is written as `dimension:value`, for example `filter[]=rbac_group_id:{id}`. Repeating the parameter within one dimension means OR, and combining different dimensions means AND. A request accepts at most 100 entries, and the key needs the `read:analytics` scope. The request below means "Markdown or SVG, and shared":

```bash
curl -G https://api.anthropic.com/v1/organizations/analytics/artifacts \
    -H 'anthropic-version: 2026-10-21' \
    -H "Authorization: Bearer $ANTHROPIC_API_KEY" \
    -d 'date=2026-09-01' \
    -d 'filter[]=artifact_type:text/markdown' \
    -d 'filter[]=artifact_type:image/svg+xml' \
    -d 'filter[]=is_shared:true'
```

The `+` in `image/svg+xml` should be URL-encoded as `%2B` in the query string.